**Q: Do expired requests in a Claude Message Batch count as errors? I assumed my `Errored` arm in Rust would log them.**

It won't see them. In the Anthropic Rust SDK, a request that expired or was canceled is neither `MessageBatchResult::Errored` nor `MessageBatchResult::Succeeded`. Give the match a final arm, where `kind()` reports which kind of result it was:

```rust
match line.result {
    MessageBatchResult::Succeeded(result) => { /* check result.message.stop_reason */ }
    MessageBatchResult::Errored(result) => { /* log result.error */ }
    other => eprintln!("[{id}] {}", other.kind()), // canceled or expired
}
```

`line` comes from `results.try_next().await?` on the value returned by `batches.results`, and `id` is `line.custom_id`. The logged line then names both the affected request and the kind of result that it got.